Before an engineering team adds a testing plugin to Claude, their IT administrator asks a simple question: what address does this thing talk to? He keeps an inventory of the outside services that his colleagues' tools reach, and he wants the entry to be accurate.

For the Functionize MCP plugin in the Claude marketplace, the answer appears under "What's included" on its listing. The plugin contains a connector named Functionize, and the listing says that it connects to `mcp.functionize.com`. The plugin's description explains the purpose: it connects Claude to the hosted Functionize MCP server. The administrator records the connector name, Functionize, and the host, `mcp.functionize.com`, in his inventory.